An Admin API key for the Plugins API is a scoped key, and the primary owner of the Claude Enterprise organization is the person who creates it. The key's scopes determine which endpoints accept it. `GET` endpoints accept `read:plugins`, while `POST` and `DELETE` endpoints accept `write:plugins`, and some endpoints also accept other scopes. The Plugins API is not available to Claude Platform (Claude Console) organizations or to organizations with HIPAA readiness enabled.